The Context7 plugin from the Claude marketplace is invoked by adding the phrase "use context7" to any prompt that needs current documentation. Its listing gives two sample prompts, one about Next.js and one about Cloudflare Workers:

```
Create a Next.js middleware that checks for a valid JWT in cookies. use context7
```

```
Configure a Cloudflare Worker script to cache JSON API responses. use context7
```